`thinking-display-updates-2026-08-18` and `thinking-display-titles-2026-12-01` are Claude API betas, and each one unlocks a value of `display`, the field in `thinking` that decides what thinking blocks show.

| Beta | `display` value | What it gives |
|---|---|---|
| `thinking-display-updates-2026-08-18` | `"updates"` | Progress updates |
| `thinking-display-titles-2026-12-01` | `"titles"` | Thinking titles |

Titles reach streaming requests only, and not every thinking block gets one.